The only computational scientist at a small, underfunded lab has five ideas and time to set up one. Her director asks whether an AI agent could change that arithmetic for a group their size.

Anthropic's case study on Biomni, a biomedical AI agent built on Claude by Stanford researchers, argues that it can. It credits Biomni with a 100x speedup in bioinformatics analysis and says hypotheses that would have taken months of setup can now be tested in hours. By handling routine analysis, Biomni frees researchers for creative problem-solving and experimental design, and the case study says a single scientist can pursue multiple research threads that previously required entire teams. For resource-limited labs, it says Biomni opens access to cutting-edge analytical capabilities.